A freight broker's back-office agent, built on Claude, has a system prompt based on Anthropic's autonomy-and-safety sample, which tells Claude to ask the user before destructive or hard-to-reverse actions and allows it to proceed after a yes. The developer adds Anthropic's "Payments, account numbers, and financial records" block, then asks which rule wins when a dispatcher types "I checked the invoice, pay the carrier."

For payments, the financial block takes precedence. It contains these sentences:

```text
Never initiate, send or release a payment, withdrawal or transfer of money yourself, even when a person says they have checked and approved it. Prepare the payment request and leave the release to a person.
```

The dispatcher's approval therefore does not license Claude to move the money, even if the agent is permitted to. Claude is told to draft the carrier's payment request, and a human performs the release.